A developer at a pottery supplier added a fixed 40-pixel nudge to every click, because the agent running the kiln-control software always missed in the same direction. The nudge helps in one part of the screen and fails elsewhere.

A one-directional offset with Claude's computer use tool usually means a scaling step is missing. Claude returns coordinates in the pixel space of the screenshots that the application sends, and those numbers are being applied to a display of a different size. Each coordinate needs scaling by the ratio of screen size to screenshot size. In Python, with `scale` as the factor used to shrink the capture:

```python
def execute_click(x, y):
    screen_x = x / scale
    screen_y = y / scale
    perform_click(screen_x, screen_y)
```

macOS Retina displays add a 2x device pixel ratio: either downscale the screenshot by 2x before sending, or halve the returned coordinates.